**One egress entry ends the namespace-wide allowance**

With the MCP tunnel Helm chart's egress policy turned on, a default rule allows all pods in the release's namespace. That rule ends as soon as the server list gets its first entry. This matters for OAuth sign-in in Claude Enterprise, because an authorization server routed through the tunnel has to be listed while the policy is on. If nothing is listed yet, enter your other servers together with it. The list is the top-level chart value `networkPolicy.egress.mcpServers`.